**Our codebase has `.Validate()` after dozens of Claude calls, and people keep forgetting it on new ones. Is there a switch for this in the C# SDK?**

Yes: `ResponseValidation`. In the Anthropic C# SDK this option checks upfront that responses from the Claude API are completely well-typed, which makes it the alternative to calling `Validate` on each response by hand. Turn it on where you create the client:

```csharp
using Anthropic;

AnthropicClient client = new() { ResponseValidation = true };
```

Set this way, it covers the whole client. Without the option or a `Validate` call, the SDK doesn't throw on the rare response that mismatches its expected type until your code directly accesses the property, at which point you get `AnthropicInvalidDataException`.